**Q: Console route for dedicating an EFS storage destination to a single customer, and what's the fallback if the option is missing?**

For Enterprise Frontier Safeguards (EFS), open the Claude Console's [Data retention](https://platform.claude.com/data-controls/retention) page with **Organization** selected at the top. Under **Storage destinations**, follow **Connect storage**. In the dialog box, select **Use this storage destination exclusively for one of your customers**, then select that customer's user profile.

If the checkbox doesn't appear, cancel the dialog box and register the bucket with the Admin API instead. Don't continue without the profile: it can't be added later, and without it other customers' data can end up in the bucket.